A museum's developer can't get Anthropic's signatures to match. The body bytes are untouched and the clock is right, but the key is loaded by a decoder borrowed from the museum's link shortener, which uses the URL-safe alphabet.

The service is an AI security server, which answers allow or deny for Inference hooks (Claude Enterprise only). Its signing secret is the value after the `whsec_` prefix, encoded in standard base64 with `+` and `/`, the same alphabet as the signature in the `webhook-signature` header. A URL-safe decoder derives the wrong key bytes whenever the secret contains `+` or `/`, and most secrets do. In Python, strip the prefix and use the standard decoder:

```python
import base64

key = base64.b64decode(secret.removeprefix("whsec_"), validate=True)
```